The tres-recon-gaps skill in the TRES Finance plugin for Claude Code defines how fiat values, token quantities and signs are written when it displays reconciliation gaps. Unsigned absolute values include the on-chain balance and the calculated balance.

```js
// Fiat values
≥ $1M  → "$X.XXXM"
≥ $1K  → "$X.XXK"
< $1K  → "$X.XX"

// Token quantities
≥ 1B   → "X.XXXB"
≥ 1M   → "X.XXXM"
≥ 1K   → "X.XXXK"
< 1K   → up to 6 significant figures, trim trailing zeros

// Signs
Positive gaps: "+" prefix
Negative gaps: "−" (minus sign, not hyphen)
No sign:       absolute values (on-chain bal, calculated bal)
```